**Nextflow and Docker are installed. How do I test it?**

Run the nf-core demo pipeline. That is the verification step in the installation guide of the nextflow-development skill, part of Anthropic's bio-research plugin:

```bash
nextflow run nf-core/demo -profile test,docker --outdir test_demo
ls test_demo/
```

The first command has Nextflow run `nf-core/demo` with the `test` and `docker` profiles and names `test_demo` as the output directory through `--outdir`. The second command lists the contents of `test_demo/`, so you can see what the run produced.